Before adding a charting tool to Claude, a school administrator likes to know whether anyone has checked who built it. She is considering Sankey Diagram Maker, a plugin by Pagespool that draws flows as bands as wide as their amounts, for showing how the school's energy gets used.

The plugin's page in the Claude marketplace answers her question in the field called "Developer tier", which reads Verified. The marketplace explains the label this way: "Verified plugins come from developers whose identity Anthropic has verified." The statement concerns the identity of the developer, and the listing gives the maker as Pagespool. She can therefore note that Sankey Diagram Maker holds the Verified tier and that Anthropic did the identity check. A "Learn more" link sits next to the explanation on the page.